**Q: My cost spreadsheet prices Claude cache hits at 10% of input for every model. Still right?**

No single percentage covers all Claude models, so the spreadsheet needs a rate per model. A prompt cache read is billed as a share of that model's base input price:

- **2.5%:** Claude Fable 5.2, Claude Mythos 5.2, Claude Fable 5.1 and Claude Mythos 5.1
- **5%:** Claude Opus 5.6, Claude Opus 5.5, Claude Sonnet 5.6 and Claude Sonnet 5.5
- **10%:** other models

Take Claude Mythos 5.2, with input at $8 per million tokens. At 2.5%, a cache read costs $0.20 per million tokens, whereas your 10% assumption would give $0.80 and overstate that line fourfold.